Where Claude Code sends its OTLP telemetry depends on the infrastructure receiving it. A Honeycomb setup uses `https://api.honeycomb.io:443`, and a DataDog setup uses `https://otlp.datadoghq.com`. On AWS, the address is the team's own Application Load Balancer endpoint. In Kubernetes it is `http://otel-collector.monitoring.svc.cluster.local:4317`, while local development uses `http://localhost:4317`. These are the common infrastructure endpoints named in "A quickstart to measuring the return on your Claude Code investment", in anthropics/claude-code-monitoring-guide.